`id` on a Claude Managed Agents memory store (a beta collection of text documents that persists across sessions) has the prefix `memstore_`. It is the value you pass when attaching the store to a session. In Python it is available on the object that the create call returns:

```python
store = client.beta.memory_stores.create(
    name="User Preferences",
    description="Per-user preferences and project context.",
)
print(store.id)  # memstore_01Hx...
```

The C# and Go SDKs spell the three fields with capitals: `ID`, `Name` and `Description`.